# Reference: environment variables touched by Claude Code 2.1.285

Claude Code 2.1.285 (September 29, 2026) introduced two environment variables and changed the effect of two others.

| Variable | Status | Effect |
|---|---|---|
| `CLAUDE_CODE_DISABLE_WEB_FETCH` | New | Turns off the WebFetch tool |
| `CLAUDE_CODE_NONSTREAMING_TIMEOUT_RETRIES` | New | Limits re-sends of a timed-out non-streaming fallback request |
| `ANTHROPIC_BASE_URL` | Changed | Custom values got the 1M context window on models that have one |
| `MCP_DISCOVERY_CACHE=1` | Changed, cloud sessions | Reuses connectors' tool lists after a restart |

**Turning off WebFetch.** WebFetch is the tool that Claude uses to fetch web content. `CLAUDE_CODE_DISABLE_WEB_FETCH` is the variable to reach for when a session should go without it.

**Capping re-sends.** The retry variable is narrow. It concerns the non-streaming request that Claude Code sends as a fallback, and the case in which that request timed out.

**Custom base URLs.** A session routed through a custom `ANTHROPIC_BASE_URL` was switched to the 1M window when the model offers it, which is the case for Opus 4.7+, Sonnet 5+ and Fable. A gateway that tops out at 200K calls for running `/autocompact 200k`.

**Discovery cache.** The place where `MCP_DISCOVERY_CACHE=1` is set matters. The changed behavior applies when it is among your cloud environment's variables rather than in a settings file. Connector tool lists then carry over a session restart, while all other MCP servers go uncached and connect when the session starts.